**Keeping a slow tool out of reach of Claude's code**

*We use programmatic tool calling on the Claude Messages API for quick lookups, but our test runner takes several minutes. I want that one tool to run async. How do I stop Claude's code from invoking it?*

Use the tool's `allowed_callers` field. On the test runner's definition, either set it to direct calls only or omit it entirely:

```json
"allowed_callers": ["direct"]
```

Either way, Claude calls the tool directly instead of from its code. A direct call can be async: you answer at once with `status: "running"` and send the outcome when the tests finish. A call from Claude's code has no such option. It needs a final result, and the code waits only about 4 minutes for one.